**I like to enable every feature up front and see what gets used. Any downside to turning on all four optional browser members?**

Yes, each is off for a reason. In Claude's browser use tool (`browser_toolset_20260801`), `javascript_exec` and `file_upload` are disabled by default because they widen what a manipulated page could make Claude do. `read_console` and `read_network` are disabled because not every browser automation stack can supply those logs, and because they widen what page-controlled content reaches Claude.

Enable a member only when both conditions hold: your executor (the code running Claude's browser calls) implements it, and the task needs it. Each one is switched on separately through `configs`:

```json
{
  "type": "browser_toolset_20260801",
  "configs": { "file_upload": { "enabled": true } }
}
```

Here the other three optional members remain disabled.